**Q: I'm new to Claude prompt caching. If I already mark the last message of the conversation with `cache_control`, why would I mark the system prompt as well?**

The extra marker handles eviction. In the multi-turn caching pattern for the Claude Messages API, the system message carries its own `cache_control`. Should it go unused for more than 5 minutes and drop out of the cache, the next request puts it back. With the Python SDK, pass `system` as a list of text blocks so the marker has a block to sit on:

```python
system=[
    {
        "type": "text",
        "text": "...long system prompt",
        "cache_control": {"type": "ephemeral"},
    }
]
```

The pattern therefore uses two markers: this one, and one on the final block of the final message.